# Troubleshooting: a titled enum fails its SEP-1330 meta-schema definition

**Context.** Model Context Protocol (MCP) proposal SEP-1330, created 2025-08-11, included a JSON meta-schema for elicitation enums. A titled enum pairs each value with a display name. The checks below apply when you validate against `TitledSingleSelectEnumSchema` or `TitledMultiSelectEnumSchema` as that meta-schema defines them.

**Check the `type` constant.** The single-select definition needs `"string"`, and the multi-select definition needs `"array"`.

**Check where `anyOf` sits.** Both definitions list `type` and `anyOf` as required, and in both the `anyOf` array is a top-level property. This shape satisfies `TitledMultiSelectEnumSchema`:

```json
{
  "type": "array",
  "title": "Color Selection",
  "anyOf": [
    { "const": "#FF0000", "title": "Red" },
    { "const": "#00FF00", "title": "Green" }
  ]
}
```

**Check for extra keys.** Apart from the required pair, each definition allows only the optional strings `title` and `description`. Both set `additionalProperties: false`.

**Check every entry.** An `anyOf` entry must be an object with a string `const`, which is the enum value, and a string `title`, which is its display name. An entry that lacks either key or adds a third one is invalid.

**A known source of confusion.** The example schemas in SEP-1330 differ from its meta-schema. The titled single-select example uses `oneOf`, and the titled multi-select example nests `anyOf` inside `items`. SEP-1330 is a Final proposal preserved as a historical record, so the current MCP specification and its changelog decide which shape an implementation must use.